**Q: I'm looking at the review-reputation skill in Anthropic's Small Business plugin. I assume it needs a CRM, a payment processor and an online store all connected before it will run?**

No. The skill, published in the GitHub repository anthropics/knowledge-work-plugins, lists one required backbone source, and that one can come from any of three categories. A CRM counts (HubSpot, Monday.com, Salesforce or Zoho CRM), a payments connector counts (PayPal, Square or Stripe), and so does a storefront (Shopify or Square). Square appears in two of the categories. Every other data source deepens that backbone. The skill's `sources.md` reference file also says that the skill "works on day one with nothing connected at all," so an owner can start before connecting any tool.